# How to Make a Line Dashed in PowerPoint XML

The pitch-deck skill of the Pitch Agent plugin, in the anthropics/financial-services GitHub repository, includes a PowerPoint XML reference with a pattern for dashed lines. The pattern edits OOXML, the XML format behind a PowerPoint file.

1. **Create the shape with python-pptx.** The reference reserves direct XML for targeted changes to elements that already exist. It says never to use direct XML for initial shape creation, because shape IDs can collide.
2. **Work on a backup copy.** Invalid XML can corrupt the whole file, so the original should never be edited directly.
3. **Find the shape properties.** The line's `<p:spPr>` block has the geometry `<a:prstGeom prst="line">`.
4. **Add the dash.** Place `<a:prstDash val="dash"/>` inside the outline element `<a:ln>`, after its `<a:solidFill>`.

```xml
<p:spPr>
  <a:xfrm>
    <a:off x="500000" y="4500000"/>
    <a:ext cx="5000000" cy="0"/>
  </a:xfrm>
  <a:prstGeom prst="line">
    <a:avLst/>
  </a:prstGeom>
  <a:ln w="12700">
    <a:solidFill>
      <a:srgbClr val="E67E22"/>
    </a:solidFill>
    <a:prstDash val="dash"/>  <!-- Dashed style -->
  </a:ln>
</p:spPr>
```

5. **Check the numbers.** Sizes here are in EMUs, the unit OOXML uses for positions and dimensions. A height of `cy="0"` makes the line horizontal. The reference's conversion table puts 1 point at 12700 EMUs, so `w="12700"` gives a 1-point stroke. The same table puts 1 pixel at 96 DPI at 9525 EMUs, which makes that stroke about 1.33 pixels thick at that resolution.
6. **Replace the color.** `E67E22` is only a placeholder, and the template's brand color belongs in its place.